Four steps, split between two parties, let people use the `ant` CLI as themselves against a self-hosted Claude Managed Agents server. Steps one and two belong to the administrator: create an application registration in the OpenID Connect (OIDC) identity provider, then list that application in the provider's issuer entry in the settings file. Steps three and four are repeated by every developer: sign in through the provider, then direct `ant` to the server. This arrangement is the terminal login part of single sign-on.